"We found the cheap setup, but how much accuracy are we leaving on the table?" asks the head of a wildlife-survey transcription project. The team's search across Claude models and effort levels passed early and ended there.

By construction, a cost walk never fires the expensive corner of the grid, so the quality ceiling goes unmeasured. A declared quality probe answers the question. It is one cell, chosen from two options: the top tier at high effort (the top-right corner of the grid), or the above-grid frontier tier at low effort. The team runs it outside the cost walk and marks it in the plan as a quality reference.

That number is usually wanted once, so a single probe is enough. On a tight budget the probe can be skipped, which leaves the ceiling unknown.